A field biologist loses a week of bird recordings when a free program corrupts his files. He had even warned the colleague who modified and passed along the program that this might happen. Can he hold anyone responsible for the loss?

Section 16 of the GNU General Public License version 3 (GPLv3), "Limitation of Liability," addresses this. Unless required by applicable law or agreed to in writing, no copyright holder, and no other party who modifies or conveys the program as the license permits, is liable for general, special, incidental or consequential damages arising from use or inability to use it. That includes loss of data or data being rendered inaccurate, even if the party was advised of the possibility of such damages. Anthropic's anthropics/skills GitHub repository reproduces the clause in THIRD_PARTY_NOTICES.md for FFmpeg 7.0.2.